**An extra permission appears in a pinned list**

Leila runs a small design studio and limited her Slack connection in Claude Code to three permissions. At sign-in she notices a fourth one that she never typed, `offline_access`, and suspects a mistake in her config:

```json
"oauth": {
  "scopes": "channels:read chat:write search:read"
}
```

Her config is correct. `oauth.scopes` pins the OAuth scopes (named permissions) that Claude Code requests for a Model Context Protocol (MCP) server. If the authorization server advertises `offline_access` in its `scopes_supported` metadata, Claude Code appends that scope to the pinned list. The purpose is to let the access token be refreshed without a new browser sign-in.

Leila doesn't need to add `offline_access` herself to get this. The addition depends on the authorization server: Claude Code appends the scope when it is advertised in `scopes_supported`.